**Questions to Ask When Evaluating Chainguard's Mythos Vulnerability Hunting**

Chainguard sells software supply chain security through Claude Marketplace. Its offering includes a harness, or test setup, with which Mythos hunts for exploitable vulnerabilities in a customer's application. The answers below reflect what Chainguard's listing states.

**Does our team need its own Mythos access?**
No. Chainguard calls the arrangement "Mythos without Mythos access." Teams benefit from Mythos vulnerability hunting on their own applications without holding access themselves.

**Which bugs is it designed to find?**
The harness exercises a running copy of the application, not just its static code. Chainguard says this surfaces logic flaws, injection and resource exhaustion, problems that only show up in context when the software runs.

**Where does our source code go?**
Chainguard states that customer source code never leaves its isolated environment, an approach it calls "isolation by design." Each run takes place in a separate microVM sandbox (a small, isolated virtual machine) built from source on Chainguard OS.

**What can the sandbox reach, and what is recorded?**
Network egress, meaning outbound traffic, is absent, and no credentials are placed inside. Runs have full audit logging.

**Can our Anthropic commitment help pay for it?**
Possibly. Chainguard is available through Claude Marketplace, and a customer that is eligible can apply a portion of its Anthropic commitment to the purchase. The listing directs organizations to contact the team to find the right path for them.